**Avoiding overwritten files when unpacking a Claude export**

Extracting every archive into one shared folder risks having one part replace another, which could leave the list of artifacts incomplete. Giving each archive a separate folder prevents that. The situation comes up with a large Claude data export, where the artifact list may be divided among several ZIP files whose parts may overwrite each other.